When you choose how a Rust route reads a Claude Managed Agents (beta) webhook request, pick the option that gives you the body exactly as it arrived. A deserialized or rebuilt version is the wrong input for the SDK's verification, which is defined on the raw request body. That raw body goes into the `body` argument of `client.beta().webhooks().verify`, next to the headers, and the parsed event comes back from the call.

```rust
let event = client.beta().webhooks().verify(&body, &headers)?; // raw body, then headers
```